Each object in `items`, the list returned by the Anthropic Terraform provider's `anthropic_beta_plugin_marketplaces` data source, describes one plugin marketplace through nine read-only attributes: `created_at`, `default_installation_preference`, `id`, `last_sync_ended_at`, `last_sync_read_sha`, `name`, `owner`, `source` and `sync_status`. `created_at` is a string in RFC 3339 format. `id` carries the prefix `marketplace_`. `name` is fixed for the plugin marketplace's lifetime.